**Can I tag a Claude Managed Agents environment with my own labels, and is a description mandatory?**

Labels go in `metadata`, and the description is optional. A CreateEnvironment body in the Managed Agents beta has four top-level fields: `name`, a required string; `description`, an optional string; `config`; and `metadata`, which holds key-value pairs such as `{"key": "value"}`.

```json
{
  "name": "reporting-env",
  "description": "Runs the reporting agent",
  "config": {
    "type": "cloud",
    "networking": { "type": "unrestricted" }
  },
  "metadata": { "team": "data" }
}
```

The environment type, `networking` and `packages` are nested under `config` rather than at the top level. Raw HTTP requests need the `anthropic-beta: managed-agents-2026-04-01` header, which the SDK adds on `client.beta.environments.*` calls.